**Resumable Messages in a Message Batch**

Resumable Messages changes what a `succeeded` result can mean in the Claude Message Batches API. With this feature in use, a result of that type can be a paused turn rather than a finished one. Check for a pause and resume the turn promptly. Timing matters because the turn's resumption token can expire soon after the batch ends.